**Wrong-tunnel tokens** are revoked selectively after a Claude Enterprise MCP tunnel domain or ID correction. The tokens in scope are those that the corrected install and its added hosts used on the wrong tunnel, which is the other tunnel involved in the mistake. An Owner revokes them on the wrong tunnel's page in claude.ai. There is one exception: a token that one of the wrong tunnel's installs still uses is kept.